**Q: I'm new to TRES Finance rollups and curious about the logic. When I ask Claude what I should roll up, how is it supposed to decide?**

The decision comes from your data. In the TRES Finance plugin for Claude Code, the tres-rollup-rules skill has a discovery step, Step 2, which it calls the core analysis. A rollup rule merges many repetitive sub-transactions into one entry per day or month, so the goal is to find where the repetition is. Discovery works in two stages. First, aggregation queries show which (wallet, asset, direction) groups have the most repetitive volume, with direction meaning inflow or outflow. Second, Claude drills into discriminating filters, such as method or sub-transaction type, which can narrow a rule within a group.